**`enabled` through `reply_mode`: any subset in, the full set out**

`enabled`, `instructions`, `model`, `environment_id`, `guest_policy` and `reply_mode` make up the settings of the Claude Tag API, a beta limited to Claude Enterprise organizations. None of them is mandatory, so a request may carry just two:

```json
{"settings": {"enabled": true, "model": "opus"}}
```

The response still lists all six. The API isn't the only way in: an organization owner edits these settings at **Organization settings > Claude Tag** in claude.ai (https://claude.ai/admin-settings/claude-tag).